Up to 300k output tokens are possible from Claude Haiku 5.5 under two conditions. The request must go through the Message Batches API rather than the synchronous Messages API, whose maximum output is 128K tokens, and it must carry a particular beta header. A very long extraction result of 200k tokens, for example, fits only on this route. The beta header that enables the higher limit is `output-300k-2026-03-24`.